A new project that will call Claude Sonnet 5 on the `bedrock-mantle` endpoint can begin on a machine with no AWS CLI at all, because that tool is only an optional aid for managing credentials. What the project cannot skip is on the account side: the AWS account must be enabled for each Claude model the project plans to call. That prerequisite of Claude in Amazon Bedrock is called Amazon Bedrock model access.